**Built-in tools card and Raw view in the Claude Console**

The Built-in tools card on the Claude Console's agent form has rows for `web_search` and `web_fetch`, and those rows are where allowed or blocked domains are set for an agent in Claude Managed Agents (beta header `managed-agents-2026-04-01`). Two other web tool settings are entered in the Raw view of the agent's configuration: `max_content_tokens`, which caps fetched content, and `user_location`, which localizes search results.